# Briefing: Partners, Marketplace and AWS Routes for Claude, Late 2026

**Scope.** This briefing covers four articles from Anthropic's Claude enterprise announcements page that concern other companies' roles in delivering, hosting or selling alongside Claude.

**Claude Partner Network.** Two articles dealt with this network. The earlier one, dated Oct 21, 2026, reported that HCLTech joined as a Global Premier partner. It said that HCLTech would bring Claude into the solutions it provides for four kinds of customer: banks, hospitals, telecom companies and manufacturers. The later one, dated Dec 14, 2026, introduced a reseller program for the Claude Partner Network.

**Claude Marketplace.** An article dated Sep 23, 2026 described three companies that scaled their use of other vendors' services. CodeRabbit expanded its Vercel plan through Claude Marketplace. Power Digital and ThoughtSpot both expanded their Snowflake capacity, and they did so using their existing Anthropic commitment.

**Amazon Web Services (AWS).** On Dec 2, 2026, Anthropic published "New ways to build with Claude on AWS". The article named Claude Managed Agents for Amazon Bedrock and Claude via AWS AI Factories. Anthropic's stated point is that these two offerings give customers more choice in two matters, how they build agents and where they deploy Claude.

**Order of publication.** The Claude Marketplace article came first in September 2026, the HCLTech news followed in October, and the AWS offerings and the reseller program were both presented in December, twelve days apart.